**Format for the test cases in the Claude with Amazon Bedrock prompt evaluation lessons? CSV?**

It is JSON. In the Claude Academy course "Claude with Amazon Bedrock", the evaluation dataset (the set of example inputs used to test a prompt) is a JSON array of objects, and each object has a `"task"` key holding a task description:

```json
[
    {
        "task": "Create a Python function to extract the AWS account ID from an ARN"
    }
]
```

More test cases mean more objects of the same shape in the array. The key name matches the placeholder in the course's first prompt template, "Please provide a solution to the following task: {task}". Each test case is combined with that prompt and sent to Claude.